The `betaTool()` function in the Anthropic TypeScript SDK turns a plain JSON Schema into a tool for the tool runner, the beta helper that executes tools when Claude calls them. Zod is not required, and the import path is `@anthropic-ai/sdk/helpers/beta/json-schema`. Claude's generated input is not validated at runtime, so any checks the tool needs belong inside `run`.

```typescript
import { betaTool } from "@anthropic-ai/sdk/helpers/beta/json-schema";

const calculateSumTool = betaTool({
  name: "calculate_sum",
  description: "Add two numbers together",
  inputSchema: {
    type: "object",
    properties: {
      a: { type: "number", description: "First number" },
      b: { type: "number", description: "Second number" }
    },
    required: ["a", "b"]
  },
  run: async (input) => {
    return String(input.a + input.b);
  }
});
```